Keeping the model ID and changing it lead to different outcomes for one stored setting in Claude Managed Agents. Take an agent on `claude-opus-5-6` whose effort level is `high`, updated with this body:

```json
{"model": {"id": "claude-opus-5-5"}}
```

Since the `id` differs, the level falls back to the default for `claude-opus-5-5`. Had the `id` stayed `claude-opus-5-6`, `high` would have survived. That setting is `effort`, the sole exception to the rule that an agent update (`POST /v1/agents/{id}`) replaces `model` fields along with the object.